**Q: I figured that leaving a key blank in our Claude Desktop profile hands control back to the local config. And if a related key isn't in the profile, the local value fills in, right?**

Neither holds. A key that the managed profile sets with an empty value, or with a value that Claude Desktop can't read, still makes the app ignore other sources for that key and for its related keys.

A related key that Claude Desktop takes from the profile alone, and that the profile doesn't set, takes its default. Set it in the profile if you want another value. Adding it brings in its own related keys as well. For example, `egressProxyUrl` brings in `relaunchEnforcementHours`, and once you set that key in the profile, `configRecheckIntervalMinutes` also comes from the profile alone.